**A final output file lost by deleting too soon**

A script that downloads whatever is listed the moment an agent finishes, then deletes the session, can miss the last file the agent wrote. In Claude Managed Agents (beta), output written at the close of the final turn may take a few seconds to be listed after the session goes `idle`, and deletion destroys session-produced files permanently. The guard is the session's file list: check it for each file you expect and save them all before issuing the delete.